**We lost the exchange response for a linked customer. I figured a second approval always hands back fresh tokens. Right?**

Only for one scope set. With Linked billing (Claude Platform OAuth, beta), what you do depends on what you first asked for.

If you requested `billing:attribution` alone, send the customer to approve again with that same scope. The code exchange then returns the same connection ID plus a new access token, which you store.

If you also requested `offline_access`, the scope that yields a refresh token, a repeat approval won't help: approving `billing:attribution offline_access` again returns `invalid_grant` and leaves the connection as it was. Unlink the customer and have them link again to get new OAuth tokens.